Picture an activity timestamped 07:59 that gets indexed only after the 07:00 to 08:00 window was fetched. The 08:00 to 09:00 window will not return it, however neatly the two ranges join. A poller for Anthropic's Compliance API Activity Feed guards against this by re-querying older windows in a periodic reconciliation pass or by starting each window a few minutes early, and in both cases it deduplicates on the activity `id`.